A project manager at a maker of Claude-based language-learning apps has to turn "give our employees the protections our customers get" into tickets, and wants to know which ticket waits on which.

The feature is Enterprise Frontier Safeguards (EFS), in beta on Claude Platform, applied to the internal organization, meaning the separate organization for staff use of Claude. The work is three sequential tickets:

1. Create or link the internal organization in the Verification Portal, starting from the organization that carries customers' traffic. The link can't be undone.
2. If the portal says that it copies zero data retention (ZDR) to the organization you create, wait until Legacy ZDR is on there.
3. Set up EFS in a new workspace in the internal organization.

Running the third ticket alongside the second causes trouble: setting up EFS before Legacy ZDR is on stops the copy.